Grace, a junior engineer at an architecture practice, writes a check that the workspace itself turned Claude on. She compares the ID she finds against the value `T0123ABCD` copied from Slack, and the two never match.

She is comparing two kinds of identifier. In the `anthropic_beta_claude_tag_slack_workspace` data source of the public-beta Anthropic Terraform provider, `sources.enabled` names the settings level behind `enabled`, the setting for whether Claude is on. Its `slack_workspace` level holds `slack_workspace_id`, a String with the workspace's identifier, starting with `slws_`. Slack's own identifier, starting with `T`, is found in `slack.workspace_id`.

So `sources.enabled.slack_workspace.slack_workspace_id` should be compared with the data source's `id`, which also starts with `slws_`, while her `T` value belongs with `slack.workspace_id`. The name can mislead, because `find_one_by.slack_workspace_id` is spelled the same but takes Slack's `T` identifier.